Growers use a crop-rotation planner in which Claude Opus 5.5 works out a five-season plan. To answer follow-up questions, the developer wants to hand each chat to a different model without discarding that work.

Only some models can use it. Apart from Claude Opus 5.5 itself, its `thinking` blocks (stored reasoning) are read by six models:

- Claude Fable 5.1 and Claude Mythos 5.1
- Claude Fable 5.2 and Claude Mythos 5.2
- Claude Opus 5.6 and Claude Sonnet 5.6

A handoff to one of these keeps the reasoning on any platform that offers both models, and `input_transformations` is `[]`. Any other choice, Claude Opus 5 or Claude Sonnet 5.5 for example, makes the Claude API drop the blocks for that request and return 200. With the preserved-thinking beta header on, each drop is reported with the reason `model_binding_mismatch`.